**Reconnect button (Claude Tag admin settings)**

**Reconnect** appears at the top of Claude Tag admin settings after the organization's only connected Slack workspace has been disconnected, together with a message that it was disconnected from Slack. The button reopens the pairing dialog, where an admin redeems a fresh code obtained by sending `@Claude connect` in Slack. Any disconnected workspace leaves the **Connected workspaces** list.